With two days left before a review, an engineer at an event-planning platform still has no code for sorting client agencies into those that qualify for no-retention handling and those that don't.

Claude Code can write this code, which is Claude Platform's check of which end customers (the platform's own customers) are eligible for zero data retention (ZDR) on certain models. The engineer runs `claude update` first. Then, inside the repository that builds the platform's requests, the engineer runs this prompt:

```text
/claude-api customer-zdr-eligibility
```

The prompt doesn't work if Claude Code runs through a cloud platform or a Claude apps gateway, or if telemetry is off. The engineer must not paste the agencies' names or Anthropic's eligibility list into Claude Code.